**Closing two instances when a run ends**

A car-wash chain runs a nightly Claude job that touches a supplier's site and a desktop inventory tool. The maintainer wants both sessions shut down whether the job finishes or throws, and has been calling cleanup code only on the success path.

For the browser and computer toolsets, in beta in Anthropic's SDKs, the pattern depends on the language. Python opens both instances in one `with` block:

```python
with (
    MyBrowser(backend, url_policy=url_policy) as browser,
    MyDesktop(display, confirm=confirm) as desktop,
):
    ...  # run the tool runner with tools=[browser, desktop]
```

TypeScript constructs them first and closes them together in `finally`:

```typescript
const browser = new MyBrowser(backend, { urlPolicy });
const desktop = new MyDesktop(display, { confirm });
try {
  // run the tool runner with tools: [browser, desktop]
} finally {
  await Promise.all([browser.close(), desktop.close()]);
}
```

`MyBrowser` and `MyDesktop` stand for the maintainer's own driver classes, the code that operates the browser and the desktop.